Once a month, the founder of a recipe-suggestion app asks for one number: how many Claude tokens the company used. The developer's script fetches a detailed breakdown and adds the lines up in a loop.

That loop is unnecessary with the Usage and Cost Analytics API, a beta API on Claude Platform. A row represents one combination of the dimensions named in `group_by[]`, so grouping by model and workspace yields a row per model and workspace pairing. When the request has no `group_by[]` and no `time_bucket_width` (the parameter that splits results by time), the response is a single row totaling the whole range.

In the Python SDK, only the dates are needed:

```python
client = anthropic.Anthropic()

rows = client.beta.organization.analytics.usage.list(
    starting_at="2026-09-01T00:00:00Z",
    ending_at="2026-10-01T00:00:00Z",
)

for row in rows:
    print(row.usage.total_tokens)
```